"Agents you can coach: how Asana builds human-agent teams with Claude" is an article published on claude.com on September 29, 2026, written by Aleksandra Todorova and Kristen Swanson. It was the third post in Anthropic's series on building human-agent teams and drew on a conversation with Arnab Bose, Asana's Chief Product Officer. The series' first post shared what Anthropic had learned from working with multiplayer AI. Its second post described how Slack turns workplace conversation into the context that agents need.